**Is there any harm in my open-source SDK wrapper cleaning up users' message arrays on the way to the Claude API? They're small fixes, and nobody asked me not to.**

There can be. Whatever your wrapper rewrites becomes a change to someone else's conversation history, and that person might have no way to see the change or undo it. On models with preserved thinking, such as Claude Opus 5.6 or Claude Haiku 5.5, altering the system prompt, tools, or an earlier message can invalidate the thinking after it. The request then fails the prefix check and can get a 400 error, over an edit the caller never made. Proxies and gateways carry the same risk. Test yours with `prefix_mismatch_behavior` set to `"error"`.